Subtitle timing and tone in a film translation tool built on the Claude API improved over five rounds of `/claude-api hillclimb`, the workflow that repeats run, read failures, change and rerun against a fixed eval. The eval and its flow directory still exist only on one laptop, and the developer wonders whether they belong in the repository.

The recommendation is to commit the eval. The harness change going into the PR is only half the value of the work. The other half is being able to re-baseline on the next model without rebuilding the eval.

For an uncommitted eval and flow directory there are three choices: commit the eval, commit the eval plus its transcripts, or commit nothing. The developer weighs them against fresh file and size counts, taken now that multiple rounds exist rather than carried over from when the eval was first built.